The `session.status_terminated` case is the shortest branch in a loop that follows dynamic workflow runs in Claude Managed Agents (beta): it contains only the exit. It does not look at which runs the client still counts as open, and it reads no stop reason. Python, inside `for event in stream:` and `match event.type:`, uses a plain `break`:

```python
case "session.status_terminated":
    break
```

TypeScript needs the labeled form, where `loop` names the `for await` over the event stream:

```typescript
case "session.status_terminated":
  break loop;
```